A settings file for a delivery-route briefing tool has a provider option whose only Amazon value is "aws". Operators keep filing tickets asking which Amazon-hosted way of reaching Claude the value stands for, and the developer had believed there was just one.

There are three. For the Messages API, Claude's direct model prompting interface, these are separate platform entries:

1. Amazon Bedrock
2. Amazon Bedrock (bedrock-runtime)
3. Claude Platform on AWS

The first two share most of a name, yet they are listed individually, and Claude Platform on AWS is not another label for either of them. The developer should split the lone option into three choices and show operators these exact names. Model coverage needs no special handling among them, because the Messages API is available for all models on each of the three.